Each member of a fitness-coaching app gets a prompt built from their own training history. Hoping to make every morning check-in feel instant, the developer plans to load all 5,000 prompts at dawn, in case those members open the app.

This is pre-warming the Claude API prompt cache, done with `max_tokens: 0` requests that write a prefix before real traffic arrives. It is not worthwhile in three cases:

- The prefix is small or below the cacheable minimum, so the cold-write penalty is negligible.
- The prefix varies per request or per user, leaving nothing shared to warm.
- Many distinct prefixes would be warmed speculatively. Each is a ~1.25× write, and the cost can exceed the latency saved.

The dawn plan matches the second and third cases, so it should be dropped.